**Search results: a Claude API feature for RAG output**

Search results is the Claude API feature meant for material that a RAG pipeline has retrieved. RAG, or retrieval-augmented generation, means fetching relevant passages and giving them to the model along with the question. With this feature, the retrieved results are passed to Claude as first-class content blocks. Citation support, which links claims in an answer to the passages behind them, is built into those blocks.